**Q: Brightdeck has separate export tools for PowerPoint and PDF, correct? What about pulling up decks?**

Correct. The Brightdeck plugin for Claude lists one export tool for each format, `deck_export_pptx_url` for PowerPoint (.pptx) and `deck_export_pdf_url` for PDF. These match the two download formats named in Brightdeck's Claude marketplace listing. For retrieval, the listing names two more tools, `deck_get_presentation` and `deck_list_presentations`. Together these four make up Brightdeck's export and retrieval tools in Claude, alongside its other tools for creating, updating and sharing decks.